**Q: Zoom Windows Meeting SDK auth: what's the call order?**

The authentication guide in the Zoom plugin for Claude, from Anthropic's knowledge-work-plugins repository, gives this order:

1. Initialize the SDK with `InitSDK`.
2. Optionally, register a Network Connection Handler for proxy detection and wait for the `onProxyDetectComplete()` callback.
3. Create the auth service with `CreateAuthService`.
4. Attach an event listener with `SetEvent`.
5. Call `SDKAuth` with the JWT (JSON Web Token).
6. Process Windows messages, which the guide marks as critical.
7. Wait for the `onAuthenticationReturn` callback.

The proxy step belongs after `InitSDK` and before authentication. The guide says it is only needed behind a corporate proxy or for SSL certificate handling, and that most apps can skip it.